One customer of a bike-rental bot gets no answer at all. The API reports that this request can't use server-held conversation state, and the developer's code simply lets the error through.

Message threads (beta, `message-threads-2026-08-12`) let Claude's Messages API store a conversation briefly: a create request opens one, and continue requests add new messages. Either kind can fail with `thread_unsupported_request`, found at `error.details.error_code` in the error body. Code that sends the `thread` field itself handles this by giving up on threads for that conversation, not by opening another.

In Python, catch `anthropic.APIStatusError` around both the create call and the continue call. On this code, set a per-conversation flag such as `threaded = False`. Send the failed turn again as an ordinary request holding `system` and the full conversation, with no `thread` field, and send every later turn of that conversation the same way.